`anthropic.claude-haiku-4-5` is how Amazon Bedrock identifies Claude Haiku 4.5: an `anthropic.` prefix followed by the model name, with no date. Microsoft Foundry and Claude Platform on AWS leave off the prefix as well and use plain `claude-haiku-4-5`. The prefixed short form is for Amazon Bedrock only. Amazon Bedrock (bedrock-runtime) is a separately listed platform and has a longer, dated ID of its own.